A removals company's QA engineer is organizing saved requests in a desktop REST client, one folder per kind of call, and each folder can carry a default header. She needs to know what opt-in string each folder gets for the quoting agent built on Claude Managed Agents (beta).

The `anthropic-beta` header, which opts a request into a beta API, takes a value that depends on the API being called, so three groups of folders cover it:

| Folder | `anthropic-beta` value |
| --- | --- |
| Agents, environments, sessions, vaults, deployments, deployment runs | `managed-agents-2026-04-01` |
| Memory stores | `agent-memory-2026-07-22` |
| Files API, Skills API | none (out of beta) |

She should not set the first value at the collection level where every folder inherits it, since a memory store request with both values returns a 400. The SDKs choose these values automatically.